Most mismatches in the Transcript and Safety Case bucket of an Enterprise Frontier Safeguards workspace (beta, Claude Platform on AWS) go to your Anthropic account team: a missing entry, or the wrong bucket. One result you resolve in the Claude Console instead. On the workspace's Data retention page, choose your bucket for **Safety Case and Transcript storage**, then click **Save**. This is the remedy when the **Cases, transcripts** field reads **Not copied to your storage**.